A beekeeping logbook app sometimes receives a response in which Claude requested an extension-service article, yet no article text came with it. The developer has started writing a small downloader to fetch such pages and pass them in by hand.

That downloader is unnecessary. `web_fetch` is a server tool, one that the Claude API executes itself, and a pending call runs at the start of the next request. This holds in both situations that leave a call pending. After a `pause_turn` response, the next request re-sends the assistant content unchanged. After a mixed response, where Claude also called the app's own `hive_records` function and `stop_reason` is `tool_use`, the next request adds a user message of client `tool_result` blocks.

The follow-up request must still define `web_fetch` in `tools`, because the API returns an error if the waiting tool is missing.